**Q: I've got an Admin API key, which I figured covers anything under `/v1/organizations`. Why does updating Google project data controls give me a 403?**

An Admin API key is the wrong credential here. The Claude API beta endpoint Update Google-Managed Project Data Controls (`POST /v1/organizations/providers/google/projects/{project_number}/data_controls`) answers an Admin API key with a `403` error, because it requires a credential that identifies a user or a service account.

Two kinds of credential work:

- An OAuth access token with the `org:admin` scope.
- An organization-scoped API key that belongs to a user or service account whose organization role can update these controls. The `admin`, `owner` and `primary_owner` roles can.

Switch to one of those and send the request again.